A port authority's rollout tracker has a tile labeled "people not yet switched." It displays the month's active chat users, and the number stays high even though nearly everyone moved over in the second week.

The tile misreads the monthly count from the Claude Enterprise Analytics API. The rollout concerns Chat and Cowork unified, which brings Cowork's features into claude.ai chat. Weekly and monthly counts can include a user under chat or Cowork and also under Chat and Cowork unified whenever the window holds activity of both kinds, even on different days. A clerk who chatted in week one and switched in week two can be counted under chat and in `chat_cowork_unified_monthly_active_user_count`.

The monthly chat figure therefore does not measure holdouts. The tracker can show the two counts side by side as overlapping groups and use the overall active user count, which the switch does not change, for headcount.